**Design Note: An Event Dispatcher for Claude Managed Agents Approval Flows**

This note describes an application component that forwards events to a Claude Managed Agents session and sometimes has new system context to deliver while a tool call is pending.

**Scope.** The dispatcher covers all six event types a client may send: `system.message`, `user.define_outcome`, `user.custom_tool_result`, `user.tool_confirmation`, `user.interrupt` and `user.message`.

**Approvals.** A tool call can pause until the client approves or denies it with `user.tool_confirmation`. The approval path has to be wired for two settings. One is `always_ask`. The other is `auto`, where a pause occurs if the server reached no determination about the call.

**Holding system context.** A session blocked on a confirmation or a custom tool result sits idle with `stop_reason: requires_action`. In that state a `system.message`, the event that appends privileged system-level context, gets through only by trailing a tool result event in the same request. Until the pending tool events are resolved, it is rejected when sent alone or next to a `user.message`. The dispatcher therefore holds such context until it can trail a tool result event or the pending events are cleared. With async tools there is one more accepted ordering, a `system.message` placed after a `user.message` in a single request.

**Model gate.** Support for `system.message` is decided by the agent's primary model alone, since the event reaches only the primary thread and subagent models are ignored. An unsupported primary model, such as Claude Sonnet 5, produces the validation error `model_does_not_support_mid_conversation_system`, which the dispatcher treats separately from an ordering rejection.